One question settles whether an integration with Claude Fable 5.2 or another preserved-thinking model has any work to do: between two requests, does anything already sent come back different? The parts to examine are the earlier turns, the system prompt and the tool list, including changes that arrive indirectly. A "no" means the Claude API's check on replayed `thinking` blocks finds a match and the integration can stay as it is. Only a "yes" calls for a preserved-thinking migration.